**A hook that suddenly dials localhost**

An automation developer wanted to stop `kubectl` from hanging in the script that launches his Claude Code self-hosted runners on demand. He added `--request-timeout`, and now the commands try to connect to `localhost:8080`.

His script is a `spawn-runner` hook for runners behind the self-hosted Agent Proxy (public beta), and it runs in a pod that has no kubeconfig file. In such a pod, `--request-timeout` makes `kubectl` ignore the pod's service account and connect to `localhost:8080`, so he removes the flag.

To cap the running time, he starts each `kubectl` command with `timeout` and turns exit status 124 from `timeout` into exit 1, so that the session retries. The hook's egress policy check uses this pattern, exiting 1 on failure or timeout:

```bash
timeout 10 kubectl -n claude-runners get networkpolicy claude-runner-egress >/dev/null || { echo 'egress policy check failed or timed out' >&2; exit 1; }
```